**Q: What does "feature collision" mean in a Claude Security config audit?**

Feature collision is one of eight option-interaction patterns listed in the Configuration Interaction Audit, the third stage of the attack-surface-analysis skill in the Claude Security plugin for Claude Code. It involves two features that are enabled independently of each other. The initialization or resource choices of one feature make the other unusable or unverified, and yet the affected feature's code stays reachable. The audit is interested in this kind of implicit interaction because it reports only joint effects that the developer did not intend.